Claude may begin answering in a Slack channel with a guest present after a Terraform apply, even though the configuration never mentioned guests. That omission can be the cause. For Claude Tag channel and workspace resources (beta, Claude Enterprise only), the Anthropic provider erases a stored guest policy that the configuration doesn't declare, including one of `restrict`. The setting to declare in `settings` is `guest_policy`.